Citations that point back to the actual files and messages accompany the finished work of Anthropic's knowledge work agent. That agent takes a task with several steps and follows it all the way to a real deliverable, where a conversational AI tool would leave the user with an answer to convert by hand. Anthropic described both traits in June 2026 as part of how Claude Cowork operates.